`needs_revision` and `satisfied` are two of the values that `result` can take on a `span.outcome_evaluation_end` event in Claude Managed Agents (beta). That event follows the grader's evaluation of the agent's work against the outcome's rubric, and `result` indicates what happens next. With `needs_revision`, the agent starts a new iteration cycle. With `satisfied`, the session transitions to `idle`.